**Am I right that Cowork can only ever touch the folders I connected, and nothing else on my computer?**

That's right for folder access, but it isn't the whole picture. Your folders stay on your computer, and Claude reaches only the ones you've connected. It does so through the Claude Desktop app, and only while that app is open. If you close the app, a cloud task keeps running without access to your local files.

Three things aren't limited to the connected folders: computer use (where Claude clicks, types, and navigates your screen directly), desktop extensions, and local MCP servers. If a Cowork task uses any of those, don't treat your folder list as the boundary.